# Troubleshooting: a Claude plugin, skill, or connector isn't where you expect it

**Something added in claude.ai is missing in Claude Code.**
Check which account is signed in. MCP connectors (links to external services), skills (written task instructions), and plugins (packages of these and more) that you add in claude.ai or the Claude desktop app are saved to your account. Claude Code picks them up when you sign in there with that same account.

**A plugin installed in the terminal doesn't appear in claude.ai or Cowork.**
This is expected. Plugins installed from the Claude Code command line aren't added to your account. Add the plugin in claude.ai or the desktop app to save it to the account; a plugin on your account also loads in your Cowork tasks.

**A plugin's agent doesn't run in chat.**
Chat uses three parts of a plugin: its skills, its commands, and its connectors. Agents, which Claude delegates parts of a task to, run in Cowork and Claude Code. Move the task to one of those two if it depends on an agent.

**You aren't sure whether something has to be added again on your phone.**
It doesn't. Whatever you add in claude.ai or the desktop app belongs to your account, so you have it in chat on the web, desktop, and mobile wherever you sign in.

**You can't remember whether you added a connector.**
Open **Your connectors** at https://claude.ai/customize/connectors/yours, which lists the MCP connectors you've added.